Hiding all of `/Users` from a sandboxed process while keeping the workspace readable takes one deny and one allow:

```
denyRead: ["/Users"], allowRead: ["."]
```

This works because the allow entry outranks the deny entry for reads. Blocking only SSH keys needs just `denyRead: ["~/.ssh"]`, and with nothing denied (`denyRead: []`) everything can be read, which is the default. Anthropic Sandbox Runtime (srt) calls this read model deny-then-allow.